**The same three arguments, turn after turn, at a kayak rental**

A kayak-rental company's route advisor repeats itself on every turn. Its Python loop on the Messages API passes the model name, the tool list and the whole conversation each time:

```python
response = client.messages.create(
    model="claude-opus-5-6",
    max_tokens=1024,
    messages=messages,
    tools=tools,
)
```

The developer wants to know where each argument lands if the loop is hosted.

Claude Managed Agents (beta, header `managed-agents-2026-04-01`) divides them between two resources. The model, the system prompt and the tools go on the agent definition, created with `client.beta.agents.create()`. The conversation belongs to the session, which stores history server-side. When a paddler asks a follow-up about tides, the client sends only that message as a `user.message` event and does not resend the earlier turns. The `messages` list and the code that appends to it can be removed.